A Go program that manages Claude Code managed settings group by group, for an organization's role-based access control (RBAC) groups, can read one group's settings, list across groups, remove a group's settings, or write them. Those four operations are `Get`, `List`, `Delete` and `Set`. A call to `New` or `Update` has nothing to resolve to, because neither method exists on this service. In the Anthropic Go SDK (anthropic-sdk-go), all four sit on the beta service `client.Beta.Organization.ClaudeCode.ManagedSettings.RBACGroups`.

```go
// Writing uses Set; RBACGroups has no New or Update.
settings, err := client.Beta.Organization.ClaudeCode.ManagedSettings.RBACGroups.Set(ctx, rbacGroupID, params)
```